The address `api.markifact.com` is what the Markifact connector connects to. That connector is bundled with two further components, one called `google-search-console` and the other called `getting-started`. Together, the connector and the pair of components are the listed contents of the Claude marketplace plugin Google Search Console by Markifact, which Markifact makes.